To compare results, a developer at a crop planning startup wants to try the newest checker for Anthropic's access records and go back to the old one if anything looks odd. Both would point at one progress file.

With `axt-verify`, Anthropic's verifier for the Access Transparency transparency log (beta), that breaks the way back. An earlier release must not be given a `--state` file that a newer release has saved, because it reports every event that was waiting for a checkpoint (the log's signed commitment to its entries) as a verification failure.

Copy the file before the newer release's first run:

```bash
cp /var/lib/axt-verify/25f6429a-3293-49bf-afed-cb312911554b.state \
   /var/lib/axt-verify/pre-upgrade.state
```

The newer release keeps using the original file. If the developer returns to the earlier release, she passes it `pre-upgrade.state` through `--state`.